The email-sequence skill belongs to the Marketing plugin in Anthropic's knowledge-work-plugins GitHub repository. It designs and drafts multi-email sequences, supplying the full copy along with timing, branching logic, exit conditions and performance benchmarks. Its description lists the situations it is meant for: building onboarding, lead nurture, re-engagement, win-back or product launch flows, producing a complete drip campaign with A/B test suggestions, and mapping a sequence end-to-end with a flow diagram.